**A colleague says she never noticed her Claude Enterprise invitation, so I POSTed another one for the same address and got a 400. Isn't that how you resend?**

A repeat POST doesn't act as a resend. `POST /v1/organizations/invites` in the Admin API refuses the request with a 400 in two duplicate situations: a pending invite already exists for that email address, or the address already belongs to a member of the Claude Enterprise organization. The error names the existing resource, so read it to learn which case you hit. If it points to an invite, her first invitation is still `pending`. If it points to a member, she is already in the organization and no invitation is needed.